Yusuf, an infrastructure engineer, is designing two setups: an always-on server that fetches agent work itself, and a throwaway sandbox given one job that something else already claimed. The Anthropic TypeScript SDK's `client.beta.environments.work.worker(...)` has a form for each.

`.run()` is the long-lived form, for a poller process of one's own:

```ts
import Anthropic from "@anthropic-ai/sdk";

const environmentKey = process.env.ANTHROPIC_ENVIRONMENT_KEY!;
const client = new Anthropic({ authToken: environmentKey });
const ctrl = new AbortController();
process.once("SIGTERM", () => ctrl.abort());

await client.beta.environments.work
  .worker({
    environmentId: process.env.ANTHROPIC_ENVIRONMENT_ID!,
    environmentKey,
    workdir: "/workspace",
    signal: ctrl.signal,
  })
  .run();
```

Here the client authenticates with the environment key, and SIGTERM aborts the signal passed to the worker. `.handleItem()` is the per-item form. It reads the `ANTHROPIC_*` env vars and services the one work item already claimed. `runner/runner.mjs` in the claude-quickstarts Vercel demo uses it, since the webhook function does the claiming.